The `evaluation` field on `agent.tool_use` and `agent.mcp_tool_use` events reports how a Claude Managed Agents tool call was evaluated, and it appears alongside `evaluated_permission`. It was announced on September 10, 2026 with the `auto` permission policy. Under `auto`, the server evaluates each agent or MCP tool call and takes one of three actions: it runs the call, denies it, or pauses for your approval.